An operations lead at a small touring theater company has added a publishing plugin to Claude and built a schedule dashboard in the conversation. Now she wants to put it online next to the company's other published work and look after all of it. She asks what step is still missing.

The plugin is Spacefast, and the missing step is the account connection. Its listing in the Claude marketplace states: "Connect your Spacefast account to publish and manage your team’s Spaces." Spaces is the name Spacefast gives to what a team publishes and manages there. The connection serves two purposes, according to the listing. The first is publishing, which gets her dashboard out of the conversation and into a form that can be shared. The second is managing the Spaces that belong to her team.